**An unexpected value in a Workspace inventory**

Kenji maintains a spreadsheet of his organization's Claude Platform Workspaces, filled by a script that uses Anthropic's `ant` command-line tool. The script compares each setting with a list of known values. In one storage-related column it flags the word "none" as unrecognized, and Kenji suspects that the field failed to load.

The value is a real one. Version 2.22.0 of the `ant` CLI, released on 2026-12-18, added `none` to the Workspace `safeguards_storage` setting, and the release note said the value is for zero data retention.

Kenji should run `ant` 2.22.0 or later, add `none` to the script's accepted values for `safeguards_storage`, and label it in the spreadsheet as the zero data retention value. Treating it as a blank cell would misreport the Workspace.